A team lead keeps a hand-typed changelog of retired machine sign-in rules: what each was called, who turned it off and when. Entries get forgotten, so he wants his script to fill them in.

The response of the Claude API's beta Archive Federation Rule endpoint (`POST /v1/organizations/federation_rules/{federation_rule_id}/archive`, called with an `org:admin` OAuth token) describes the federation rule, which binds an external OIDC identity to Anthropic. In the example response, `type` is `federation_rule` and `id` is `fdrl_01SDCCSbTxrXDpWc1phhtcfK`. Its fields include:

- `name`, `description`, `attributes`
- `issuer_id`, `issuer_name`
- `oauth_scope`, `token_lifetime_seconds`
- `applies_to_all_workspaces`, `workspace_id`, `workspace_ids`
- `archived_at`, `archived_by_actor_id`
- `created_at`, `created_by_actor_id`
- `updated_at`, `updated_by_actor_id`

His changelog can take `name`, `archived_by_actor_id` and `archived_at`. It cannot take workspaces from this response, because archiving empties `workspace_id` and `workspace_ids`.